Amara is starting a fresh provisioning tool for a university research computing group, and it has to manage MCP tunnels. A colleague hands her an old snippet that calls `/v1/organizations/tunnels/{tunnel_id}/archive`, and she is about to copy it.

Copying it would tie new code to a deprecated endpoint. That path is the Claude Admin API's beta Archive Tunnel call, which has been superseded and will be removed after a migration window. A new integration should use `/v1/tunnels` on the Claude API.

The newer route needs two things. Requests carry this beta header:

```
anthropic-beta: mcp-tunnels-2026-06-22
```

They authenticate with a WIF token that holds the `workspace:manage_tunnels` scope. The old snippet's `mcp-tunnels-2026-05-19` header and `org:manage_tunnels` scope are meant for existing integrations, and they work during the migration window.